First-week activation doubled at the no-code platform Bubble, and so did first-month retention, with twice as many users still active when their first month ended. The Bubble case study ties both results to the launch of the company's Claude-powered AI app generator. That tool turned prompts into full working apps and was Bubble's second step, following an earlier page generator.